While setting up an agent that reconciles warehouse stock sheets, Tomás started writing out the same settings once for every tool. Most of the lines were identical, and only two tools needed anything different.

Claude Managed Agents (beta, `anthropic-beta: managed-agents-2026-04-01`) separates these two cases. In the agent's `tools` array, the `agent_toolset_20260401` entry, which supplies the built-in tools, has two places for settings. Whatever should apply across the toolset by default goes in the `default_config` object. Settings for one particular tool go in the `configs` array, where each object picks its tool by `name`.

```json
{
  "type": "agent_toolset_20260401",
  "default_config": { "enabled": true, "permission_policy": { "type": "auto" } },
  "configs": [
    { "name": "web_fetch", "enabled": false },
    { "name": "web_search", "enabled": false }
  ]
}
```

Tomás writes the common settings once and lists only his two exceptions. He sends this entry in the body of `POST https://api.anthropic.com/v1/agents`.